Holding a key down during a scroll can be requested within the `scroll` action of the Claude Messages API computer toolset. A single key such as `"shift"` or `"ctrl"` works as a value, and so does a combination such as `"ctrl+shift"`. The value goes in an optional field of `ComputerScrollInput` named `text`.

```json
{
  "scroll_direction": "down",
  "scroll_amount": 1,
  "text": "ctrl+shift"
}
```